**Cheat sheet wanted: which Claude models think with no `thinking` field?**

*Our TypeScript wrapper for the Claude API never sends `thinking`. Which models still reason before answering?*

Most of the newer ones do. Extended thinking is the reasoning step Claude runs before its answer, and what an omitted field means depends on the model:

- Claude Opus 5.6, Claude Sonnet 5.6 and Claude Opus 5.5 always think, whether or not you send the field.
- Claude Opus 5 and Claude Haiku 5.5 have adaptive thinking on by default, so a request without the field still runs it.
- Opus 4.8 and Opus 4.7 do no thinking when the field is left out.

Your wrapper therefore gets thinking from the first two groups and none from Opus 4.8 or Opus 4.7.